Feedback on an architecture diagram is gathered component by component. A click on a node brings up a modal with the component's name, file path and a textarea; once saved, the comment joins a sidebar list (component name, preview, delete button) and the node gains a colored border as an indicator. Removing a comment refreshes that node's look and rebuilds the generated prompt. This workflow is click-to-comment, which the code map template of the playground skill in Anthropic's Playground plugin describes as the key differentiator of code maps.